# Acceptance test: does the Agent Proxy's NetworkPolicy work?

After applying a Kubernetes NetworkPolicy to the pod that runs Claude Code's self-hosted Agent Proxy, test both what it allows and what it denies. A runner here is the self-hosted process that Claude Code sessions run on, and `doctor` is the proxy's diagnostic check. Begin once the pod is ready.

| Run from | Target | Expected result |
|---|---|---|
| Proxy container | `API:` line of `doctor` | Passes |
| A runner pod | Proxy Service, port 8443 | Connects |
| A pod in another namespace | Proxy Service, port 8443 | Can't connect |
| Proxy container | Kubernetes API | Can't connect |
| Proxy container | One host in every blocked range | Can't connect |
| Proxy container | Each address of its own node | Can't connect |

For the blocked targets, pick an HTTPS port known to be open. Port `10250` on the node is one choice:

```bash
curl --noproxy '*' --connect-timeout 5 https://<node-address>:10250
```

Read the output with care. When `curl` reports a certificate error, the connection got through and the host is not blocked.

A failing row means the policy needs a fix and another `kubectl apply`. The node row has an additional cause to rule out: certain network plugins keep letting a pod talk to the node it runs on, so review the plugin's settings whenever the node's address replies.

If the work calls for deleting the policy altogether, follow this sequence: stop the proxy, remove the policy, apply the repaired policy, and then start the proxy.